**Q: What does a beta header actually do for me, and why does my agent's sandbox setup involve one?**

A beta header on the Claude API opens access to experimental features and new model capabilities before they become part of the standard API. Cloud environments in Claude Managed Agents are at that stage, in beta on every model, and their required header is `managed-agents-2026-04-01`. The Python SDK reflects the stage too, with environment calls living under `client.beta`:

```python
environment = client.beta.environments.create(
    name="python-dev",
    config={
        "type": "cloud",
        "networking": {"type": "limited", "allow_package_managers": True},
    },
)
```

That call defines a sandbox configuration, and each session that references its ID gets an isolated Linux container. `managed-agents-2026-04-01` is the only beta header listed as required for this.